**`/memories` and the memory tool's commands**

`/memories` is the directory in which the Claude API memory tool operates. The tool is client-side and lets Claude keep files between sessions, with storage handled by the developer's implementation. It supports six commands on those files:

- `view`
- `create`
- `str_replace`
- `insert`
- `delete`
- `rename`